A computer science student, Nadia, wants to read through a Claude Code add-on's files. Her plan is to install it first, look around, and switch it on later if it seems fine.

That order is risky, because installing a Claude Code plugin also enables it. The exception is a plugin whose manifest or marketplace entry sets `defaultEnabled: false`, and only as long as she hasn't enabled it herself. An installed plugin can execute arbitrary code on her machine with her user privileges.

Nadia can inspect the plugin without installing it. She clones the repository that holds the plugin's directory and runs:

```bash
claude --plugin-dir <plugin directory> plugin details <plugin name>
```

The command reads the plugin's files without starting a session and prints a `Component inventory`. She can then read `hooks/hooks.json`, `.mcp.json` and the files in `bin/` before deciding.